A `.migration` folder holding comparison and migration execution data may be left behind after a cloud assessment against Amazon Web Services (AWS). The user can remove it once the work is complete, or keep it and use it to carry out the move to AWS. The tool that may create this folder is Migration to AWS, the no-cost plugin listed as migration-to-aws on claude.com's plugin marketplace.